Interleaved thinking reaches beyond the Claude API. The feature, which is Claude's thinking between tool calls, is also stable on:

- Amazon Bedrock
- Amazon Bedrock (bedrock-runtime)
- Claude Platform on AWS
- Claude Models on Google Cloud (Anthropic managed)
- Claude Models on Google Cloud (Google managed)
- Microsoft Foundry

One caveat repeats on each of them: Claude Opus 4.5 and Claude Haiku 4.5 interleave only with the deprecated extended thinking and the beta.